Reading a moderation verdict from the Claude API in Python involves finding the right content block and then decoding it. A generator expression walks through `response.content`, keeps the blocks of type `"text"`, and `next` takes the first match. This works with a prompt that told Claude to answer with only a JSON object and no code fences.

```python
text_block = next(block for block in response.content if block.type == "text")
assessment = json.loads(text_block.text)
contains_violation = assessment["violation"]
```

Both of Anthropic's content moderation examples, `moderate_message` and `assess_risk_level`, perform the decoding step with `json.loads(text_block.text)`.